**A standalone follow-up message on Amazon Bedrock**

A standalone follow-up is a message that depends on an earlier exchange but is sent by itself. When "And 3 more?" goes to Claude through Amazon Bedrock as the only message in the request, Claude sees that isolated message and nothing else. It does its best to respond, yet the answer won't make sense. The earlier "What's 1+1?" exchange is absent from the request, so Claude cannot tell what the question refers to.